Every job at a print shop advances through a workflow engine that expects one decision per step: never zero, never two. Its developer gets that from Claude Fable 5 by combining a lower bound with an upper bound:

```json
{"type": "any", "disable_parallel_tool_use": true}
```

In the Claude API's `tool_choice`, type `any` demands at least one tool call, and `disable_parallel_tool_use` allows at most one. Type `tool` with a name pairs with the flag in the same way.

This exactly-one guarantee is gone on models that reject forced tool use: Claude Fable 5.1 and 5.2, Claude Mythos 5.1 and 5.2, Claude Opus 5.5 and 5.6, and Claude Sonnet 5.5 and 5.6. The closest setting there keeps only the ceiling:

```json
{"type": "auto", "disable_parallel_tool_use": true}
```

A response may then hold no call, so the engine has to detect that case and retry the step.